**The `project` setting source and `--add-dir` directories**

In Claude Code, the `project` setting source is the channel through which skills, commands and subagents load from any directory added with `--add-dir`. Excluding that source stops them from loading. The exclusion is made with `--setting-sources` on the CLI or with `settingSources` in the Agent SDK. Bare mode has a narrower effect on the same set: it skips the commands and subagents that come from a flag-added directory.